SEP-1850, the Model Context Protocol (MCP) process proposal created on 2025-11-20, reserves status changes for sponsors. A sponsor is the Core Maintainer or Maintainer who champions a SEP (an MCP proposal) through review, and only that role should edit the `Status` field or the pull request's status labels. Authors should ask their sponsor when they want a status changed. The proposal is Final and preserved as a historical record, so it leaves out changes made after finalization.